A hardware store's project helper feeds Claude passages from paint and tool manuals, and some passages carry source references saved from earlier answers. After the move to Claude API version `2026-10-21`, those requests returned a 400 error. The developer's workaround was to wrap each passage in a `search_result` block, hoping that one more layer would get it through. The error stayed.

Nesting gives no exemption. Under `2026-10-21`, the Messages API returns a 400 error when a `user` message contains a `text` block with a non-empty `citations` array, and the rule covers both positions: directly in the message and inside a `search_result` block.

The helper's cleanup step has to look at both levels. For each `user` message, it clears `citations` from top-level `text` blocks and also from the `text` blocks held within any `search_result` block.